Responsibility for a correct Claude Code managed settings rollout rests with whoever deploys it, even when the configuration began as a published template. The example files for Jamf, Iru (Kandji), Intune, and Group Policy are maintained by the community, and they may turn out to be unsupported or to contain errors. That caution is stated in the README of the mobile device management (MDM) deployment examples, found under `examples/mdm` in the anthropics/claude-code repository on GitHub.